A developer at a regional theater pulls ticket figures out of a shared spreadsheet for a weekly report. This week the numbers in his report don't match what the box office staff see on screen, and he can't tell whether he is reading the wrong cells or getting formulas in place of values.

One skill in the Google Sheets Skills - Automations.app plugin, available in the Claude marketplace, addresses this. It is called `google-sheets-api-read-planning`, and it has two jobs. It plans range reads through the Google Sheets API, the interface that programs use to reach a spreadsheet, and it debugs authorized reporting when values, formulas, or ranges differ. His mismatch falls under the second job. The plugin's listing describes its Sheets API planning as read-only, which suits a report that only pulls data out.